**Q: I'm new to Claude and mostly use it on my Android phone. Where do I browse for the connectors that put a clickable app in the conversation?**

Those are interactive connectors, and the path to them is the same in Claude for Android and Claude for iOS:

1. Select **+** in the message box.
2. Select **Connectors**.
3. Select **+** at the top of the page to open the directory. If a menu opens, select **Browse connectors**.
4. Open the directory's sort and filter menu and select **In-chat UI**.

With that filter applied, you see only interactive connectors. As you scroll the directory, a connector's row can also carry an **Interactive** label, which is another way to spot one.